The only Mythos version that both Bedrock options list for adaptive thinking (Claude setting its reasoning depth per request) is Claude Mythos 5.1. Amazon Bedrock adds Claude Mythos 5, and Amazon Bedrock (bedrock-runtime) adds Claude Mythos 5.2. All three versions appear for Claude Models on Google Cloud (Anthropic managed) and for the Claude API, which also includes Claude Mythos Preview. Claude Platform on AWS has none, so platform choice matters when picking a Claude Mythos model.